**Copying `compose.config.yaml` during a Compose upgrade**

`compose.config.yaml` is the settings file of self-hosted Claude Managed Agents on Docker Compose. Without your copy of it, the server starts with default settings and no warning. If `keep-names.sh`, the script that records database and volume names, failed or didn't run the first time in an upgrade, copy the file from the old Compose directory. Here `<new-directory>` is the full path of the new Compose directory:

```bash
cp compose.config.yaml "<new-directory>/"
```